**`DANGEROUSLY_OMIT_AUTH` with a non-loopback bind**

`DANGEROUSLY_OMIT_AUTH` turns off the API token check in the MCP Inspector (v2), and it must never be combined with a non-loopback bind. That pairing opens an unguarded, process-spawning backend beyond the local machine. If other people need to reach the Inspector, place a real access-control boundary in front of it: an authenticating reverse proxy, an SSH tunnel or a private network.